**When no member can be given a seat in Claude for Government**

Seats cannot be handed to anyone in a Claude for Government organization that has no seat tier available to it. The block lifts once a tier becomes available, which is the job of the organization owner or of the party named in the step itself. The Readiness page in the organization admin portal reports this gap as the unfinished check **Assign a seat tier to the organization**.